**What applies before anyone configures Claude Tag**

With nothing stored for a Slack channel, its workspace or the organization's Slack defaults, Claude is on and uses the product's default model. In the terms of the Claude Tag API, a beta available to Claude Enterprise organizations, `enabled` resolves to `true` and `model` resolves to `null`. The guest policy is the other setting with a non-null fallback: `guest_policy` becomes `{"type": "restrict"}`. `instructions`, `environment_id` and `reply_mode` stay `null`.